**Treating `product_surface` as an open set**

`product_surface` names the product behind a session in the Compliance API (Claude Enterprise), with values such as `claude_science` and `claude_in_chrome`. New product surfaces can ship, so today's values should not be handled as the complete set. An integration should pass through any value it does not recognize and ignore response fields it does not expect. Those two habits keep it working when further products appear.